**Troubleshooting Claude task budgets: refusals, overruns, truncation and 400 errors**

These entries cover `output_config.task_budget`, the beta Messages API setting that gives a supported model, such as Claude Opus 5.6, a token allowance for a multi-request agentic loop.

**Symptom: the model declines the job, shrinks it sharply, or stops early with partial work.**
Suspect the budget first. When the allowance is clearly too small for the request, a supported model such as Claude Opus 5.6 might avoid starting work that it cannot finish, which looks like a refusal. A 20,000-token budget on a multihour agentic coding task is a typical case. Increase the budget before you investigate any other parameter.

**Symptom: the request fails with a 400 error after you lower the budget.**
Check `task_budget.total`. The smallest accepted value is 20,000 tokens, and this minimum is the same for all supported models. Being accepted doesn't make 20,000 sufficient for a large task.

**Symptom: the loop used more tokens than the budget.**
Occasional overruns are possible because the budget is a soft hint. Claude Opus 5.6 and the other supported models might run past it when cutting off the current action would be more disruptive than finishing it.

**Symptom: the response is cut off with `stop_reason: "max_tokens"` although budget remains.**
The request reached `max_tokens`, which is still the enforced limit on output when a task budget is set. It applies to each request separately. If you run at `xhigh` or `max` effort (the setting for how deeply the model reasons per step), set `max_tokens` to 64k or more, so that each request has room for both thinking and action.